A teaching assistant building a classroom notebook wants each many-agent run to print an identifier and the location of its generated plan. He has been browsing `~/.claude/projects/` by hand to guess which file belongs to which run.

With a Claude Code dynamic workflow, both values are in the result of the Workflow tool, the tool that launches Claude's JavaScript orchestration script. In the Python Agent SDK, that result is a `ToolResultBlock` inside a `UserMessage`, and it mentions the script path and task ID in plain text:

```python
if isinstance(msg, UserMessage):
    blocks = msg.content if isinstance(msg.content, list) else []
    for block in blocks:
        if isinstance(block, ToolResultBlock):
            text = block.content if isinstance(block.content, str) else str(block.content)
            path = re.search(r"Script file: (.+?\.js)", text)
            task = re.search(r"Task ID: (\S+)", text)
```

This scraping is a demo convenience and not a stable API. Workflows require Claude Code v2.1.154 or later; `claude-agent-sdk` 0.2.90 and later bundle a compatible CLI.